A crossword-clue generator returns HTTP 404 on one model while another works. Its author calls Claude through a Google Cloud project and suspects that the failing name needs some Google-specific spelling, so he tries suffixes and prefixes.

Respelling won't help. Claude Models on Google Cloud (Anthropic managed) uses exactly the model IDs of the Claude API, for example `claude-sonnet-5-6` for Claude Sonnet 5.6. A 404 `not_found_error` is what comes back when a request names a model that your Anthropic organization doesn't have access to. Access is therefore the thing to check. The organization in question is the one that setup created for the Google Cloud project, which is separate from any other Anthropic organization the company has.

Retirement dates are shared too. This offering follows the Claude API's lifecycle schedule, so the dates under Model deprecations are the ones to plan around.